An enabled destination that covers a workspace is what makes the Claude API export that workspace's OpenTelemetry spans. The destination names your observability platform's OTLP endpoint and how to authenticate with it. Both conditions matter: a disabled destination receives nothing, and an enabled one exports only for the workspaces that it covers. Once a destination starts covering a workspace, allow up to a minute for spans from that workspace to arrive.